**Questions and answers on running work through TinyFish**

*Which TinyFish tools search, read and automate the web for Claude?*
In the TinyFish plugin from the Claude marketplace, those tools are `search`, `fetch_content`, `run_web_automation` and `run_web_automation_async`.

*How are runs and batches managed?*
The plugin has `get_run`, `list_runs` and `cancel_run` for runs, and `batch_status` and `batch_cancel` for batches.

*Can the browser be controlled directly?*
Yes. For direct control, TinyFish can open a headless cloud browser session, and that session offers CDP access for Playwright, Puppeteer, or Selenium.

*Which tools handle those cloud browser sessions?*
Three do: `create_browser_session`, `list_browser_sessions` and `close_browser_session`.

*Are there other tools besides these and the website monitoring tools?*
Four more are offered: `get_search_usage`, `list_fetch_usage`, `get_wallet` and `guide_next_step`.

*What kinds of jobs does TinyFish say people commonly run?*
Its listing names scraping and data extraction behind logins and navigation, and downloading invoices, receipts and billing statements from a customer portal. Lead generation appears too, through scraping of tables, app reviews and local businesses. The remaining uses that it names are scraping public profiles and posts on social media, capturing website screenshots, searching public records and trademarks, researching across many sources, and pulling live data from web apps.